**Troubleshooting: missing events in a Managed Agents stream (TypeScript SDK)**

These entries cover Claude Managed Agents sessions read through the beta method `client.beta.sessions.events.stream` in `@anthropic-ai/sdk`, which delivers session events over SSE for a `for await` loop to consume.

**Symptom: the start of the turn is missing.**
Check whether you sent the message before opening the stream. Anything that happened earlier than the moment of opening is not delivered on that stream. Open first, then send:

```typescript
const stream = await client.beta.sessions.events.stream(session.id);
await client.beta.sessions.events.send(session.id, {
  events: [{ type: "user.message", content: [{ type: "text", text: "..." }] }],
});
```

**Symptom: the loop finished without an error, but the agent wasn't done.**
The end of a stream doesn't prove the end of a turn. A stream may fail outright, and it may also close cleanly while the turn is still in progress. Treat the turn as over only once you have read the status event that ends it, and reconnect until you have.

**Symptom: events arrive, but no text is printed.**
The agent's words are inside the content blocks of `agent.message` events. Loop over `event.content` and take `text` from the text blocks:

```typescript
for await (const event of stream) {
  if (event.type === "agent.message") {
    for (const block of event.content) {
      if (block.type === "text") process.stdout.write(block.text);
    }
  }
}
```

**Symptom: custom tools run, yet the agent's messages never show.**
If you rely on the session tool runner, `client.beta.sessions.events.toolRunner`, remember that it executes allowed custom tool calls and doesn't surface the agent's messages. It sends no tool confirmations either. Run your own event loop beside it to print `agent.message` text and answer calls that wait for approval.